Someone looking through the Claude marketplace on claude.com for a product security plugin will find an entry with the tagline "Agentic product security platform." The product behind that tagline is Pi Security. The entry sits among the marketplace's plugins, and an "Add to Claude" link on the page is how Pi Security is offered for use with Claude.